An overlap probe tests the tier just below one that failed and then passed in an eval-driven cost search across Claude model tiers and effort levels. If tier k missed the quality floor and then cleared it at higher effort, cells of tier k-1 may still be run, provided that they project under c*, the cost of the incumbent passing cell. The comparison is the smaller model working hard against the smarter model barely trying, and nowhere else does the walk branch.